**Q: Say I ask Claude for Manufacturing to drop a note in our Teams channel or close out a ticket. Will it just ask me to confirm the channel and then do it?**

It won't, and its command-center rules forbid that offer. Posting to a channel, sending mail, closing a ticket and updating a record are things the plugin never does. The skill is told to hand over ready-to-use text and say plainly that you perform the action, for example: "I don't post to Teams. Here's the text to paste." Where the content is a draft, such as a close-out note or a channel message, the skill produces it and labels it as a draft. It must never offer to act "once X is confirmed," because that promises a capability that does not exist, and the person waits for a post that never comes.